Vocabulary help and sentence frames are meant for every student, not only those working below grade level. For that reason, the math reference of Anthropic's `k12-lesson-differentiation` skill has Claude place a glossary, sentence frames, an "If you finish early" anchor task and an open-ended reflection prompt on all three tiered worksheets. Because each item is pulled from `shared`, the data common to all tiers, the three versions match by construction. The requirement answers rubric O5, UDL (Universal Design for Learning) across all tiers.